Nineteen tools make up the published tool list of a lease abstraction connector for Claude. The count includes two names about reviews, `lease_save_review` and `lease_load_review`, one about templates, `lease_save_template`, and also `lease_export` and `lease_account`. The connector with these 19 tools is CREparser Lease Abstraction, which is listed in the Claude marketplace and can be added to Claude.